Claude Opus 5.6 takes mid-conversation system messages, meaning `role: "system"` entries appended to the Messages API `messages` array, on Amazon Bedrock (bedrock-runtime), Claude Platform on AWS, Claude Models on Google Cloud (Google managed) and Microsoft Foundry (hosted on Anthropic). The bedrock-runtime support works through InvokeModel only, not Converse. Microsoft Foundry (hosted on Azure) does not list Claude Opus 5.6 for this feature; the Opus versions it names are Claude Opus 5.5, Claude Opus 5 and Claude Opus 4.8.